`https://aws-external-anthropic.$AWS_REGION.api.aws/v1/organizations/external_keys` is the address of Create External Key on Claude Platform on AWS. A POST to it creates an external key config, a KMS key record owned by your organization. The host includes the AWS region through the `$AWS_REGION` variable and replaces `api.anthropic.com`, the host that the Claude API uses for the same operation. On this platform, alias ARNs are rejected in `kms_arn`, and your organization's own key must be a single-Region key.